Marisol teaches high school chemistry and has built several study tools in Claude. She keeps their separate links in a notes file and wishes she had one address to give colleagues.

A Claude username gives her that. A username is a unique public @name on Claude, and it forms part of the link to a Claude profile, in the pattern claude.ai/u/your-username. The profile is where she can share artifacts, the things she has made in Claude. If she chose `marisol-chem`, her link would be claude.ai/u/marisol-chem.

Claude profiles and usernames are in beta on Ultra plans, and adding artifacts to a profile is available on Ultra plans. A profile starts private, and making it public requires a Pro, Max, or Ultra plan and isn't available in all regions. Profiles aren't available in Claude Mobile.